Someone who wants to explore an open data portal such as data.gov, open.canada.ca or dati.gov.it from Claude can find a plugin for that job in the Claude marketplace. The plugin's listing names those three sites as examples of portals built on CKAN. It is called CKAN MCP Server, and its page is at claude.com/marketplace/plugins/ckan-mcp-server.